**Q: Limits or gotchas on `user_profile_ids[]`?**

On the Claude Admin API's `GET /v1/organizations/external_storage`, which lists buckets registered for Enterprise Frontier Safeguards (the API calls them External Storage), there are two to know.

The cap is 10. The filter takes at most 10 user profile IDs, each shaped like `uprof_011CZkZCu8hGbp5mYRQgUmz9`. A list of 32 customers therefore needs four calls.

An empty entry also has a meaning: it matches storage that the calling organization holds itself. That's handy when you want to see your own storage. If you build the filter from a database column and want only customers' buckets, drop the blank values before sending the request.